**Recording Cowork and Claude Code sessions without a new integration**

Enterprise customers whose members use Claude Code in the CLI or in Claude Desktop, or Cowork through Claude, Claude Desktop or Claude Mobile, need no separate integration to bring that work into their content record. The Compliance Access Key and settings that the organization already has apply to both products. The record in question is the Compliance API, and its coverage of Cowork and Claude Code on these surfaces is generally available for Enterprise.